**Q: My MCP server's unprompted sampling calls still go through today. If nothing blocks them, why was a whole proposal written about it?**

It was meant as advance warning. SEP-2260 (Model Context Protocol, created 2026-02-16) stated that it intended to serve as public notice of the change before future protocol versions that will not be compatible with standalone server-initiated requests. It acknowledged that the MCP data layer of the time didn't enforce the association, yet `roots/list`, `sampling/createMessage` and `elicitation/create` MUST still be tied to an originating client request. Calls that happen to work are prohibited regardless, and such servers need an alternative design. The SEP is Final and isn't updated, so the current specification and its changelog show the requirements now in force.